**Q: I like minimal keys. My tool fetches the Claude Enterprise IP allowlist, appends a VPN range, and saves it. Smallest set of scopes?**

A single scope does it: `write:ip_allowlist`. On an Enterprise Admin API key, that scope both reads and replaces your organization's IP allowlist, so the fetch and the save are covered without adding `read:ip_allowlist`. This is an exception, as the other write and delete scopes for these keys don't cover read endpoints.

The write operation is a replacement of the allowlist, which fits your fetch, append, and save flow. For a tool that only needs to view the list, `read:ip_allowlist` is the scope to pick. The Admin API IP allowlist endpoints are in beta.